**Q: I'm new to Anthropic's Small Business plugin and noticed something called tax-season-organizer. Is it a tax advisor?**

It is a skill in the Small Business plugin, which lives in the anthropics/knowledge-work-plugins GitHub repository, and its job is to prepare tax-season materials for the owner's accountant. It does not give tax advice. The skill's framing note reads: "This skill produces prep material for a CPA, not tax advice." Claude is told to say so early in the work and to state every assumption explicitly, so that the accountant can adjust the numbers. What the owner ends up with is a structured document that the accountant can work from directly.